Before recommending an add-on to a client, a freelance web developer likes to write down exactly which operations it offers. His client already works with Microsoft Clarity and has asked what the matching entry in the Claude marketplace actually includes.

The Microsoft Clarity plugin, described as an MCP Server for Microsoft Clarity, provides three tools:

- `list-session-recordings`
- `query-documentation-data`
- `query-analytics-data`

One tool name begins with "list" and the other two begin with "query". The names line up with the three areas that the plugin's listing says it gives AI systems access to: session recordings, documentation and project analytics. The developer can therefore tell his client that the listing shows exactly three tools, and he can copy those identifiers into his recommendation as written.